Claude for Outlook, the Claude add-in for a user's Outlook inbox and calendar, has left public beta. Anthropic announced in its Claude changelog that the add-in is now generally available and is offered on all paid plans. The changelog entry carries the title "Claude for Outlook is now generally available." People who already used the add-in during the beta did not have to take any action when the status changed.